**Worked example: a team lead looks for the right Claude feature**

Priya leads a small operations team that has started using Claude. She writes to a colleague, Tom, who set Claude up for the group: "Our work lives in tools we've used for years. Is there something in Claude that hooks it up to them, and where do I read about it?"

Tom works through the question in two steps.

**Step 1: name the feature.** Priya wants Claude joined to tools and data that the team has already adopted. That need matches connectors, the feature whose job is to connect Claude with the tools and data sources a team is already using.

**Step 2: pick the reading.** The Claude Help Center has a Connectors collection, and Tom matches each of Priya's likely questions to one of its three groups:

- For an overall understanding of connectors, he points her to General, which has 8 articles.
- For questions about pre-built connectors, the first of the two kinds, he points her to Pre-Built Connectors, also 8 articles.
- For questions about custom connectors, the second kind, he points her to Custom Connectors, which is a single article.

His reply reads: "The feature is called connectors. The Help Center covers a pre-built kind and a custom kind, plus general guidance. Since the idea is new to you, I'd open General first."